The `fallbacks` parameter is how a Claude API request opts in to server-side refusal fallbacks, meaning that a named fallback model is tried when the request is refused. Opting in is required: leave fallbacks out, and a refusal is where the request ends. For that reason, `fallbacks` belongs by default in new code written for Claude Fable 5.2 (`claude-fable-5-2`). The parameter is a beta feature that is sent on the beta messages call with the header `server-side-fallback-2026-07-01`, and the fallback model to use is `claude-opus-4-8`.